**Git commands printed, branch unchanged, exit status 1**

Seeing Claude Code list git commands for a branch switch without running them is expected behavior in some setups. The person runs those printed commands to move to the right branch. A script that passes `-p` keeps getting exit status 1 for as long as the switch hasn't happened. The command that behaves this way is `claude --teleport`, and the behavior dates from November 20, 2026, when version 2.1.330 was released.